**Most of our Claude Managed Agents jobs are routine, but now and then one is really hard and I'd love to turn the effort up for just that run. Where would I put that?**

Put it in a `model` override when you create that session. The override is a full `model` object that replaces the agent's for this session, so give it the model ID along with the level you want:

```json
{"id": "claude-opus-5-6", "effort": "high"}
```

The level names are `low`, `medium`, `high`, `xhigh` and `max`, but the one you pick must be supported by the model in the override; otherwise the request returns a 400 error. If the agent has an `inference_geo` pin, repeat it in the override too, because omitting it clears the pin for that session.